`gcloud storage ls --long --recursive` is the command for confirming that an Enterprise Frontier Safeguards (EFS, in beta) test request reached a platform's bucket on Claude Models on Google Cloud (Google managed). It's pointed at the bucket's `slab/` prefix, where a new file is expected within a few minutes of the request. A platform makes its first request a test and runs this check ahead of any real traffic.

```bash
gcloud storage ls --long --recursive gs://YOUR_BUCKET_US/slab/
```